**A leak risk when an agent moves to a server**

Picture a web search result carrying a prompt injection that steers an agent into opening files. On a server without any upload path, the files within reach are other sessions' transcripts and the container's environment, so file access brings a leak risk. The Claude Cookbook's hosted Claude Agent SDK research agent (Python, May 22, 2026) avoids this by dropping the Read tool and narrowing its tool list to WebSearch.